Desktop scheduled tasks in Claude Code are recurring jobs that run on your own machine by way of the desktop app. They are the best option for tasks that need direct access to local files, local tools, or uncommitted changes. This sets them apart from Claude Code's other scheduling options, which execute in the cloud (cloud scheduled tasks), in a CI pipeline (GitHub Actions), or in the current CLI session (`/loop`).